Approximately $40,000 was the figure Anthropic gave for the combined value of all prizes in one of its Claude.ai promotions, where each winner was awarded a Claude Max 5x Plan subscription lasting four months. The amount was an approximation and not an exact sum. It appeared in the Official Rules of the 2025 Claude 4 Invite Sweepstakes.